**Do I have to assemble `tool_result` blocks myself for browser actions?**

*With my custom tools I catch every call from Claude and hand-write the result. I expect the same plumbing for the browser toolset. Right?*

No, the SDK takes over that plumbing. With the browser and computer toolsets (beta) in Anthropic's Python and TypeScript SDKs, the SDK is the connection between Claude and your browser or desktop. It does three things in order. First it runs whatever checks you configured. Then it forwards each call that passes to your driver, the component you supply to operate the browser or desktop. Finally it takes the driver's return value and builds the `tool_result` from it.